`compact()` on the Claude Cookbook's Python `InstantCompactingChatSession` swaps a long Claude conversation for its pre-built session memory, a summary prepared in the background. The new history is a single user message carrying that memory, followed by any messages not yet summarized. Afterward `last_summarized_index` becomes 1, and the whole swap runs under the session's lock.

```python
with self._lock:
    unsummarized = self.messages[self.last_summarized_index :]
    summary_message = [
        {
            "role": "user",
            "content": f"""This session is being continued from a previous conversation. Here is the session memory: {self.session_memory}.Continue from where we left off.""",
        }
    ]
    self.messages = summary_message + unsummarized
    self.last_summarized_index = 1
```